**Matching answers to a server's questions in MCP**

A Model Context Protocol (MCP) client ties each answer to its question by reusing the key the server chose. If the server's `InputRequests` map had an entry named `github_login`, the client's result goes under `github_login` too:

```json
{
  "github_login": {
    "action": "accept",
    "content": { "name": "octocat" }
  }
}
```

The value is whichever result type fits the request, for instance `ListRootsResult`, `CreateMessageResult` or `ElicitResult`. The 2026-07-28 specification's Multi Round-Trip Requests (MRTR) pattern names this map of answers `InputResponses`.